`libseccomp-dev` (the seccomp library development files) and a C compiler, `gcc` or `clang`, are optional Linux dependencies of Anthropic Sandbox Runtime (srt). The package already includes pre-generated seccomp BPF filters for x86-64 and arm, so these tools are needed only on a different architecture where no pre-generated filter is available. The package name varies by distribution:

```bash
apt-get install gcc libseccomp-dev    # Ubuntu/Debian
dnf install gcc libseccomp-devel      # Fedora
pacman -S gcc libseccomp              # Arch
```